`self_hosted` is a kind of environment in Claude Managed Agents, Anthropic's hosted agent service. An environment describes where an agent's tools execute. Ordinarily Anthropic provisions a sandboxed container for each session (each run of the agent) and the tools execute there. With a `self_hosted` environment, the developer's own worker takes the place of that container and becomes the location of tool execution.